**Getting MCP Events webhooks to a locally running Inspector**

An MCP server will not send Events webhooks to a local address; it requires a public `https` one. To receive them in the MCP Inspector web client, tunnel to the UI port with `cloudflared tunnel --url http://127.0.0.1:6274` or:

```bash
ngrok http 127.0.0.1:6274
```

Since this exposes the whole port, never run `--dev` behind it, and leave the tunnel's hostname off both `ALLOWED_ORIGINS` and `MCP_INSPECTOR_ALLOWED_HOSTS`. Then tell the Inspector the tunnel's URL in **Client Settings → Webhook receiver (Events)**, through the `MCP_WEBHOOK_PUBLIC_ADDRESS` variable, or with the `--webhook-public-address` flag.